Bubble, the no-code app development platform, faced a specific challenge before AI: visual development languages required a significant time investment to learn, and new users often churned, or left the product, before reaching the moment where things clicked. Zachary Tessler, AI Engineering Lead at Bubble, said in Anthropic's case study, "The #1 business challenge we solved was showing value to users faster."